The founder of a language-learning startup, Noor, wants live video lessons inside her app. Her developer says Zoom offers two kits for this and asks which one to use. She doesn't know what the choice should hinge on.

The decision tree in the preflight runbook of the Zoom plugin's `general` skill answers in one line: when unsure between the Meeting SDK and the Video SDK, route by UX model, meaning the kind of experience users will have. The two models it names are the Zoom meeting UI and a fully custom session.

Noor's question is therefore about what students should see. Lessons held in Zoom's meeting interface point to the Meeting SDK. Lessons in a fully custom session, with screens her own team designs, point to the Video SDK.